Code that constructs `AnthropicVertex` and uses model IDs shaped like `<model>@<date>` needs three edits to reach the Anthropic-operated API on Google Cloud: swap the client, supply a project and workspace ID, and rewrite those older IDs as `<model>-<date>`. Before the edits, complete first-time setup and grant the caller `roles/claude.user`. These steps move an application from Vertex AI to Claude Models on Google Cloud (Anthropic managed). With the beta TypeScript client:

```typescript
import { AnthropicGoogleCloud } from "@anthropic-ai/google-cloud-sdk";

// ANTHROPIC_GOOGLE_CLOUD_PROJECT and ANTHROPIC_GOOGLE_CLOUD_WORKSPACE_ID are set
const client = new AnthropicGoogleCloud();
```